**After several rounds of automated review, I worry about an agent undoing an earlier fix or handling the same finding twice. Does the Qodo plugin for Claude Code guard against that?**

Both cases are addressed by safety features in the Qodo plugin's qodo-pr-resolver skill, which fetches Qodo's AI-generated review comments on the current branch's pull request and lets you fix the issues. One feature is oscillation prevention, which detects when a fix would reverse a prior decision. The other is automatic deduplication of findings across multiple review rounds. The plugin's listing in the Claude plugin marketplace gives these two as examples of the skill's safety features.